**Does adding a key reach back to older data?**

It doesn't. Data that was written before the key took effect isn't protected by it. This limit applies to the key that a platform's customer can create for Enterprise Frontier Safeguards (EFS) on Claude Platform, which shouldn't be confused with the key that belongs to the bucket. A customer-held bucket can also be set up without this key, since registering the customer's own encryption key is optional.